**Can an agent spam the openshell-policy reviewer with rule requests?**

It can try, but the openshell-policy design in anthropics/claude-quickstarts caps the load. A proposal is an agent's request for a network rule, and the reviewer handles five proposals per sandbox per pass, with one proof each. Rejected proposals are dealt with by a further part called the breaker. One cost is not held back: in `claude` mode, each proposal that falls inside the ceiling (the most access that kind of agent may ever have) still costs a reviewer session.